Brand-style, a skill in Anthropic's Small Business plugin, requires a preview before a brand is saved. Claude renders a small sample page as an HTML artifact in the house style, defined in `shared/artifact-style.md`, with the candidate brand applied. The page holds a title, one stat tile, a short table and a status pill, so the owner sees real components rather than a color swatch. Claude then asks one question: "Match?" Any adjustment, such as "darker green," is applied and previewed again.